When the severity or likelihood assigned to a litigation matter changes, materiality is meant to follow, so the user is asked whether to reclassify it. A similar question arises when a regulator acts, for example through a subpoena, a CID or an enforcement notice, because such action usually triggers disclosure analysis. These two positions are stated in the materiality prompts of `/matter-update`, a skill in the litigation-legal plugin that Anthropic hosts in the GitHub repository anthropics/claude-for-legal.